**Comparison: similar names, different status under Anthropic's BAA**

Several Claude capabilities share a name across products but differ in their treatment under Anthropic's Business Associate Agreement (BAA), the agreement that covers its HIPAA-ready services.

**Computer Use.** On the Claude Platform first-party API, Computer Use is eligible, as are the Token Counting, Models, Org Management and Compliance APIs, under versions of the BAA accepted after 4/1/26. Claude Code Computer Use (beta) is not covered. It shares that status with the Claude Code Review, Security and Remote Control betas, with Claude Code cloud sessions (including those started from Claude Code on the web or Claude Desktop), and with Claude Code in the Claude mobile app.

**Code execution.** In Claude Enterprise chat, File creation & code execution is eligible except for network access and external sites, alongside Chat, Voice, Web search and Research. On a HIPAA-ready API organization, Code Execution is neither covered nor accessible. The Batch API, Files API (beta), Skills API (beta) and Web Fetch are equally uncovered and inaccessible there.

**Microsoft Foundry.** The Claude API through Microsoft Foundry, Anthropic-hosted or Microsoft-hosted, is eligible with the HIPAA configuration enabled, though some features, such as the Compliance API, are not available in Foundry. Claude Code through Microsoft Foundry is available but not covered. That "available but not covered" group also holds Claude Code through Amazon Bedrock, Google Cloud's Agent Platform, an LLM gateway or a custom base URL, and the VS Code and JetBrains extensions.